Zero data retention (ZDR) does not extend to the Claude API's code execution tool, which is marked as not eligible. The tool runs Claude's Bash commands and file operations in a sandboxed container, and the data in that container is retained for up to 30 days. The 30-day figure is an upper bound on how long the container data is kept.